# Diagnostics and code navigation count as plugin use in Claude Code

Delivering diagnostics and answering a code navigation request both register as use in Claude Code when a plugin's language server does them. A user who checks `/plugin` for plugins that have gone idle will therefore not find such a plugin listed as unused, provided its server is active in their sessions. This is how an LSP plugin, one that includes a language server, avoids the **Not used recently** header.